**Who submitted it, who approved it? And why is the reviewer sometimes missing?**

For skills and plugins sent to the organization library, the Compliance API's `org_library_submission_resolved` activity (from `GET /v1/compliance/activities`) names both people. `submitted_by_user_id` is the member who made the submission, and `reviewed_by_user_id` is the library reviewer who made the decision. The reviewer field is unset in two situations. One is a submission accepted without review, which shows `publish_policy` "open" on the same record. The other is a reviewer whose account had been deleted by the time the record was written. A missing reviewer ID is therefore not proof that nobody reviewed the item; check `publish_policy` as well.